# Briefing: the Shopify plugin in the Claude marketplace

**What it is.** Shopify is a plugin listed in the Claude marketplace at claude.com/marketplace/plugins/shopify. Its one-line description reads "Build, manage, and analyze your Shopify store," and the listing carries an "Add to Claude" link. The longer description calls the product Shopify for Claude.

**The central claim.** In the listing's words, Shopify for Claude makes starting, running and growing an online store "as easy as having a conversation." That sentence is the listing's own description of the plugin.

**Where merchants can sell.** The listing states that Shopify supports five ways of selling:

- online
- in person
- B2B (business to business)
- on marketplaces
- internationally

**Who it addresses.** Five kinds of business are named as ones that Shopify suits: people who run a print on demand business, sellers of digital products, operators of online boutiques, dropshippers, and merchants who serve wholesale buyers. For all of these, the listing says, "Shopify gives you the foundation to build, sell, and grow."

**How large the toolset is.** The plugin lists 24 tools by name. Together they cover products, collections, orders, customers, inventory, discounts, analytics, images, shop information and GraphQL. The list begins with `search_products` and ends with `validate_graphql_codeblocks`.